A project with no type checker, and with tests that need credentials, still has a mandatory check once its code moves to the `anthropic` Python SDK 1.x. Type checking applies only where a checker is configured, and tests apply only where they run credential-free, but compiling the upgraded files has to succeed in every project. For an upgrade limited to `src/`, the command is `compileall`:

```bash
python -m compileall -q src/
```